Three kinds of documentation show that a quality measure was captured on purpose for reporting: a section of the note devoted to quality measures or health maintenance, attestation language specific to the measure, or a structured screening result. Unless the note shows such deliberate capture, a CPT Category II tracking code (four digits followed by F) stays out of the output. Claude receives this instruction from procedure-coding, a skill in Anthropic's anthropics/healthcare GitHub repository that turns visit notes and operative reports into claim-ready procedure codes.